# Troubleshooting: worktree sessions behave differently after updating to Claude Code 2.1.327

These entries cover Claude Code sessions that work in a git worktree. Run `claude --version` to confirm the installed version. All of the changes date from 2.1.327 (November 17, 2026).

**Symptom: the worktree is not removed when Claude leaves it.**
`ExitWorktree` was changed to ask before removing a worktree that may hold unsaved work. In don't-ask mode, or when nobody is there to answer, the removal is refused. An allow rule, auto mode or bypass permissions mode can still allow it.

**Symptom: the Bash sandbox received a different extra folder than before.**

```bash
claude --worktree --add-dir ../shared
```

For a relative `--add-dir` that names a folder beside the launch folder, the release gave the Bash sandbox that folder, instead of one beside the worktree.

**Symptom: `--add-dir ..` no longer opens the parent folder.**
For some `--worktree` starts with a relative `--add-dir` above the launch folder, such as `..`, the Bash sandbox was changed to get only the worktree. A `--bg` (background) session started this way also gets only the worktree. This applied to some such starts, not all of them.

**Symptom: Bash commands prompt or fail more often.**
Check whether `permissions.blockReadsOutsideWorkingDirectories` is in use. The release made it ask about more Bash commands in bypass and auto modes and deny some in auto mode. More Bash commands that name a path under a Read or Edit deny rule became outright refusals, where the setting used to ask.